# Case study: one member's plugin, from request to Inventory

Priya, a member of a Claude Enterprise organization, builds a plugin for writing meeting summaries and selects **Publish to org** on its page to offer it to the organization's library. Nobody has chosen a value for the **Publishing** setting, so the plan default applies. Enterprise defaults to **Requires review**, though some Enterprise organizations default to **Open**. Hers requires review. On a Team plan the default would have been **Open**, with no review.

**First request.** Omar, an Owner, sees that the pending request is tagged **Possible duplicate**, which marks a request that looks similar to other items in the organization. The review page can list up to three such items. It shows two here, and Omar follows the **Compare** link beside each. One existing plugin overlaps heavily with Priya's.

Omar selects **Deny** and writes a reason that asks her to keep only the parts the existing plugin lacks. The reason appears on Priya's plugin page, and the request is closed.

**Second request.** A denial ends only the one request, so Priya revises the plugin and submits a new one. Omar waits until the security scan is no longer pending, approves, and chooses **Available to install**.

**Afterward.** The plugin is now listed on the **Inventory** tab in **Organization settings**, together with the organization's other plugins. Omar can change its availability there. If the plugin is no longer needed, he can delete it from its menu.